**`reply_mode` in the Claude Tag API**

`reply_mode` takes a reply mode object that controls how Claude takes part in a Slack channel. Unlike the other five Claude Tag settings, it isn't inherited from the workspace or from the organization's Slack defaults. Only the channel's own value applies, and the setting is `null` if the channel stores none. The Claude Tag API that exposes it is in beta for Claude Enterprise organizations only.